**Q: January is reconciled in Claude Cowork. My auditor wants a formal write-up, and I keep fixing the same kinds of errors. Can Claude help with either?**

Both are follow-up prompts in the same Cowork conversation. For a formal reconciliation report to keep or give your auditor, ask:

```
Create a reconciliation summary document I can save for my January records.
```

To find recurring problems in how transactions are recorded, ask Claude to analyze the adjustments:

```
Which expense categories needed the most adjustments? Are there patterns I should address in how I record transactions?
```

The second prompt helps you fix the root cause of those repeated errors.